**Noopur Davis on findings, vulnerabilities and exploitability**

Noopur Davis, EVP, Chief Information Security and Product Privacy Officer at Comcast, told Anthropic that vulnerability discovery is becoming faster and easier and that the volume of findings is enormous. "Validation of these volumes of findings is the new bottleneck," Davis said in the article published October 6, 2026. Davis also separated three stages: a finding becomes a vulnerability only after validation confirms the underlying issue, and a vulnerability becomes exploitable only when it can actually be exploited in the target environment.